A gain of 22.6 points, from 66.3 to 88.9 out of 100, separated the old agent setup from the new one in a first round of blind human scoring, while other market creative agents stood at 76.7. A later round with a stricter panel, the latest reported, gave the new agent 83.7, compared with 81.9 and 77.1. These results come from evaluations run by the AI creative platform Magnific, and the agent that led both rounds is the Claude-powered Magnific Agent.